How long is an agent token allowed to live? A greenhouse-automation service enforces its own cap when it verifies tokens from self-hosted Claude Managed Agents. Its author wants to count from the "not before" time whenever one is present, and to reject tokens without it once the upgrade from 0.16.0 is done.

Both ideas cause trouble. When upgrading from 0.17.0 or earlier, the new release adds an `nbf` claim to agent tokens and sets it 15 seconds before `iat`, the issue time. A lifetime counted from `nbf` would include those extra 15 seconds, so a service that limits token lifetime should measure it from `iat`.

Making `nbf` mandatory has to wait too. The old release doesn't send the claim, so a rollback would produce tokens that the greenhouse service turns away. Leave `nbf` optional for as long as rolling back is still possible.